**Why version, launch method or repository data is missing from Claude Code telemetry**

A default Claude Code OpenTelemetry export leaves out the version, the launch method and the repository, because three variables default to false. Repository identity, taken from the `origin` remote, appears as `vcs.repository.url.full`, `vcs.owner.name`, `vcs.repository.name` and `vcs.provider.name` once you turn on `OTEL_METRICS_INCLUDE_REPOSITORY` on v2.1.269 or later:

```bash
export OTEL_METRICS_INCLUDE_REPOSITORY=true
```

For the launch method, set `OTEL_METRICS_INCLUDE_ENTRYPOINT` to true and read `app.entrypoint`. For the Claude Code version, set `OTEL_METRICS_INCLUDE_VERSION` to true and read `app.version`.